After Excel, PowerPoint, Word, or Outlook crashes or hangs while Claude for M365 is running on Windows, an administrator may want the report that Windows saved about the failure. Such reports come from Windows Error Reporting and land in one of two places, one tied to the signed-in user and one covering the entire computer. The machine-wide location, as Microsoft Learn gives it, is:

```text
%ProgramData%\Microsoft\Windows\WER
```